**How to Draft Section 10.1.9.1, "Data Collection and Management Responsibilities"**

These steps follow the NIH/FDA template for Phase 2 and 3 Investigational New Drug (IND) or Investigational Device Exemption (IDE) trials. The template ships with the clinical-trial-protocol skill in Anthropic's anthropics/healthcare repository, whose generated protocols are preliminary and do not constitute FDA or IRB approval.

1. **Describe data capture.** Name the type or types of capture and any data standards or common data elements in use. State whether capture is paper or electronic, distributed or central, and batched or ongoing. Give the expected time for submitting case report forms (CRFs).
2. **Move fine detail elsewhere.** Detailed descriptions of source documentation, CRFs, form-completion instructions, data handling procedures and data monitoring procedures belong in the MOP or the data management plan.
3. **Declare any CRFs used as source documents.** The practice is acceptable, but the protocol should then separate the data collected on CRFs from the data collected from other sources.
4. **Assign responsibilities.** Cover the IND/IDE sponsor (if applicable), the award site, clinical sites, laboratories and the Data Coordinating Center (DCC). Include each one's role in data collection, in review of data, trial materials and reports, and in retention of source documents. Describe coding dictionaries and, if applicable, reconciliation processes. Where one location generates data and another group receives them, describe what each party is responsible for.
5. **List standards with versions.** Give the planned data standards, formats and terminologies for collecting, tabulating and analyzing study data. The template points to the FDA guidance "Providing Regulatory Submissions in Electronic Format — Standardized Study Data", the Study Data Technical Conformance Guide, and the FDA guidance on human pharmaceutical product applications and related submissions using the eCTD specifications.